**Decision guide: which donor and client data can go into a nonprofit's Claude account?**

This guide is for staff at a nonprofit that uses an organization Claude account on the Team or Enterprise plan. Most donor and client information can go into that account, provided the use stays within the organization's own AI use policy, the written rules its leadership has signed. The type of data decides how much care is needed.

| Data | Can it go into Claude? |
|---|---|
| Donor data, such as names and giving history | Yes, within your policy. |
| Client-identifying information, such as names and case notes | Yes, within your policy. Claude Academy's policy template for nonprofits makes it an ask-first item. |
| Health and disability details | Leave them out unless your organization has the HIPAA-ready version of Claude, which is offered on Enterprise plans only. |
| Immigration status | Handle it the same way as health details. |

"Ask first" is the template's category for legitimate but higher-stakes work. The staff member takes the use case to the person who owns the policy before starting, they agree on guardrails, and the decision gets written down.

A nonprofit on Team can't get the HIPAA-ready version on that plan, so its staff leave out health details, disability details and immigration status.

For anything the table doesn't settle, ask one question: "Would I be comfortable if a colleague saw this in a shared project?" If the answer is no, leave the material out or strip the identifying details before putting it into Claude. Applying the test takes no legal training.